Tana, once connected to Claude, supplies its stored material as context for conversations. The Claude marketplace listing for Tana names four kinds of content that become usable this way: meeting transcripts, decisions, typed documents and action items. In the listing's wording, these serve "as fuel for any Claude conversation," so the content is offered for Claude conversations in general and not for a single kind of task.